`"sensitive": true` is the marker that protects a configuration field, such as an API key, in a desktop extension (a packaged local MCP server for Claude Desktop). The developer sets it on the field in manifest.json:

```
"sensitive": true
```

Claude Desktop then automatically encrypts the value using the operating system's secure storage. That storage is Keychain on macOS, Credential Manager on Windows, and the distro's keychain manager on Linux.